**Q: Which tools does the `permissions` block in Claude Code's HIPAA settings example shut off?**

It blocks five tools that send content off the computer: WebFetch, Projects (file uploads to a claude.ai project), SendUserFile, ShareOnboardingGuide and Artifact.

The block, part of `settings-hipaa.json` in the anthropics/claude-code repository, does two more things. It keeps Claude's own file reads and edits out of credential files and folders, and it removes bypass permissions mode. The file is a sample recommended as a starting point, and each organization is responsible for confirming that its configuration meets its own needs.